**Reading the group URLs of the Claude Enterprise Admin API**

A group is a named set of people in a Claude Enterprise (claude.ai) organization, and it can have roles attached. The Admin API exposes groups under `/v1/organizations/rbac_groups`. Claude Console organizations have no access to this part of the API. Callers authenticate with an Enterprise Admin API key, which needs `read:rbac_groups` for `GET` and `write:rbac_groups` for `POST` and `DELETE`. A key with the read-only `read:org_audit` scope can also make the `GET` calls.

Each segment added to the URL narrows the subject of the request.

*One group.* `/v1/organizations/rbac_groups/{rbac_group_id}` answers to three methods. `GET` returns the group, `POST` renames it, and `DELETE` deletes it.

*The group's people.* Appending `/members` addresses the membership. `GET` lists the members, and `POST` with a `user_id` adds one.

*One person in the group.* Appending `/members/{user_id}` to the group path addresses a single membership, which `DELETE` removes.

At the `/members` level a membership has this shape:

```json
{
  "type": "rbac_group_member",
  "rbac_group_id": "rbac_group_01UvWxYzAbCdEfGhIjKlMn",
  "user_id": "user_01AbCdEfGhIjKlMnOpQrSt",
  "email": "jane@example.com",
  "created_at": "2026-04-07T12:30:00Z"
}
```

A successful add returns one of these objects. A list request returns them with the oldest first.

The group's `source_type` decides which methods work. A `direct` group, created in claude.ai organization settings or through the API, supports all of them. A `scim` group was provisioned by the organization's identity provider and can only be read: renaming it, deleting it, adding a member and removing a member each return 400, since the identity provider owns the group and manages its membership.